**How to list the RBAC Groups that have Claude Code managed settings with curl**

These steps call the list endpoint of the Claude Code Managed Settings API. The API is in beta, and only Claude Enterprise organizations can use it. RBAC Groups are the organization's role-based access control groups.

1. Get the right credential. The endpoint accepts an organization-level Admin API key that carries the `read:claude_code_managed_settings` scope. Store it in the `ANTHROPIC_API_KEY` environment variable.

2. Send the request with the beta header:

```bash
curl https://api.anthropic.com/v1/organizations/claude_code/managed_settings/rbac_groups \
    -H 'anthropic-version: 2026-10-21' \
    -H 'anthropic-beta: ce-claude-code-managed-settings-2026-10-06' \
    -H "Authorization: Bearer $ANTHROPIC_API_KEY"
```

The `anthropic-beta` line is required on every call. Leaving it out produces a `404`, and so does calling from an organization that is not enabled for this beta.

3. Choose a page size if the default does not suit you. Without a `limit` query parameter, a page holds up to `20` groups. Any value from `1` to `100` is allowed.

4. Fetch further pages. The response includes `next_page`, which is a string or null. When it is a string, send it back as the `page` query parameter:

```bash
curl "https://api.anthropic.com/v1/organizations/claude_code/managed_settings/rbac_groups?limit=100&page=$NEXT_PAGE" \
    -H 'anthropic-version: 2026-10-21' \
    -H 'anthropic-beta: ce-claude-code-managed-settings-2026-10-06' \
    -H "Authorization: Bearer $ANTHROPIC_API_KEY"
```

Here `NEXT_PAGE` is a shell variable holding the token from the previous response. If the group order changes between pages, the call returns `409`, and you need to begin again from the first page.